Whether a Claude Code plugin's author or the marketplace maintainer tags its releases depends on where the plugin lives. The maintainer tags the marketplace repository when the plugin is listed by a relative path like `./plugins/secrets-vault`. The author tags the plugin's own repository when it is listed through `github`, `url`, or `git-subdir`. In each case, the repository to tag is the one named by the plugin's source in `marketplace.json`.